**Q: I want everyone on the Claude Office add-in to approve edits before they happen. Some people have already switched to "Accept all edits". What setting handles this, and does it affect them?**

Add `permission_mode.accept_all_edits` to the `disabled_features` key in the add-in's manifest:

```bash
disabled_features='permission_mode.accept_all_edits'
```

This keeps users in the "Ask before edits" permission mode. Neither "Accept all edits" nor "Skip all permissions" can be turned on, and anyone already in one of those two modes is moved back, so your early switchers are covered. One thing it leaves alone is connectors (MCP servers): "Always allow" choices for them are unaffected.